**Q: If I leave `ttlMs` out of `events/subscribe`, that means my MCP webhook never expires, right?**

No. In SEP-3415, the MCP Events Extension proposal created 2026-10-05, omitting the field and sending `null` mean different things. `ttlMs` is an optional, nullable integer that carries the client's suggested webhook subscription lifetime in milliseconds:

- Omitted: the server default applies.
- `"ttlMs": 3600000`: suggests one hour.
- `"ttlMs": null`: requests a subscription with no expiry.

Pick a value from how long your client expects to be around. A short-lived session should suggest minutes. A long-lived tenant that holds many subscriptions can suggest days or more, so that it isn't forced onto a refresh cadence the server invented. Whatever you send remains a suggestion, and the `refreshBefore` value in the server's response is the actual grant.